`client.files().upload(upload)` and `client.messages().create(params)` form a pair in the Anthropic Rust SDK when Claude has to work with a file. The first call sends the file to the Files API and returns an object with an `id`. The second sends a message in which a content block refers to that `id`.

```rust
let file = client.files().upload(upload).await?;

let question = MessageParam::user([
    DocumentBlockParam::from_file_id(&file.id).into(),
    ContentBlockParam::text("Summarize this report."),
]);
let params = MessageCreateParams::new("claude-opus-5-6", [question], 16000);
println!("{}", client.messages().create(params).await?.text());
```